Every settings update at a regional museum brings the same complaint. Curators asking Claude about the collection catalog get nothing through for a short stretch. The developer runs the connection on one Docker Compose host and recreates its containers in place.

That connection is an MCP tunnel in Claude Enterprise, and the pause is expected. In the standard Compose deploy, the host accepts no new requests until open calls end and the new tunnel client connects. To avoid the gap, start a second Compose project from the same directory, then stop the first one afterward.

Four conditions must all hold. The tunnel is below its tunnel client limit. `docker-compose.yaml` has no service besides `setup`, `mcp-proxy` and `tunnel-client`. The file has no `name`, `networks`, `ports`, `container_name` or named volume. The MCP servers don't use the first project's Docker network.